**Questions and answers on the Autodesk Product Help MCP Server**

**What does the server connect?**
The Autodesk Product Help MCP Server is the component behind the Autodesk Product Help plugin. Its Claude marketplace listing says that it gives AI agents a direct connection to Autodesk's official product documentation.

**How many products does it cover?**
The listing gives the figure as 110+ products. It says the direct connection to the official documentation enables answers across that range that are accurate and real-time.

**Which tools does it provide?**
There are two: `get_available_products` and `search_help_content`. These are the named functions that the server offers to an AI agent.

**What benefits does the listing claim?**
It names three. The first is support for natural language queries, which are questions asked in everyday wording. The second is accelerated onboarding. The third is a reliable foundation for intelligent agents that are built on authoritative Autodesk product documentation.

**Why does the listing call it a foundation for agents?**
Its reasoning starts from access. The listing first says that AI agents are connected directly to the official documentation and can work with trusted help content. It then presents the three benefits as following from that access, so the "reliable foundation" it describes rests on Autodesk's own documentation being what the agent draws on.

**Whose assessment is this?**
The 110+ figure and the words "accurate," "real-time" and "reliable" all come from the Autodesk Product Help marketplace listing on claude.com.